CLAUDE.md is a special configuration file that supplies Claude Code with persistent, project-specific context, such as the project's structure, its coding standards and the team's preferred workflows. Anthropic's November 2025 guide explains the mechanism: the file becomes part of Claude's system prompt. As a result, every conversation starts with that context already loaded, and basic project information does not need to be explained again.